**Starting Claude Code through a supervisor program**

Tomás works on internal tooling at an engineering firm. He wants to cap the resources each Claude Code session may use, so his launch script hands the process to a small supervisor program he wrote. The supervisor starts its children with a nearly empty environment, and he asks whether listing a few variables is enough.

It isn't. In a Claude Code self-hosted environment (public beta on Team and Enterprise plans), the runner starts a wrapper script in place of the Claude Code binary. That wrapper inherits the child's whole managed environment, which includes any variables provided by the server. Ending the wrapper with `exec` passes everything along with no extra work:

```bash
exec "$CLAUDE_RUNNER_CLAUDE_BIN" "$@"
```

`CLAUDE_RUNNER_CLAUDE_BIN` is the path to the runner's own binary. Since Tomás spawns the child another way, his supervisor must forward the full environment.